**Q: I'm about to subscribe to Claude. Can I put my VAT number on the account right away?**

Possibly, and it depends on where you are. When you sign up for a Claude Pro, Max, or Ultra subscription, the signup flow may give you the option to enter a Tax or VAT ID. That option is tied to your location, so not every subscriber sees it. You find out during signup: enter your address information, and if the address is eligible for tax purposes, an optional Tax or VAT ID field shows up. If you skip it, you can add the ID after signup in Settings > Billing, though the change then applies only to future billing cycles.